**Google Cloud (Anthropic managed): Messages API URL**

Google Cloud (Anthropic managed) receives requests to the beta Create a Message endpoint of the Messages API on the host `claude.googleapis.com`:

```
https://claude.googleapis.com/v1/projects/$ANTHROPIC_GOOGLE_CLOUD_PROJECT/locations/global/workspaces/$ANTHROPIC_GOOGLE_CLOUD_WORKSPACE_ID/invoke/v1/messages
```

Two values are filled into the path: the Google Cloud project after `projects/` and the workspace ID after `workspaces/`. The location segment is `global`, and the path closes with `/invoke/v1/messages`.